**Q: Years ago somebody narrowed our Compliance API Activity Feed job to a handful of event types to cut noise. I assumed Security posture events would still come through since they're security-related. They don't. Why?**

The `activity_types[]` filter on `GET /v1/compliance/activities` decides which types you receive. Security posture activities have the type `org_security_control_attestation_updated`, and a filter that doesn't include it keeps them away from your integration. Either include that type in the filter or read the feed unfiltered.

To fetch only these activities:

```bash
curl --fail-with-body -sS -G \
  "https://api.anthropic.com/v1/compliance/activities" \
  -H "x-api-key: $ANTHROPIC_COMPLIANCE_ACCESS_KEY" \
  -H "anthropic-version: 2026-10-21" \
  --data-urlencode "activity_types[]=org_security_control_attestation_updated" \
  --data-urlencode "created_at.gte=2026-10-20T00:00:00Z" \
  --data-urlencode "order=asc" \
  --data-urlencode "limit=5000"
```

The Compliance Access Key must cover the organization and have the `read:compliance_activities` or `read:org_audit` scope.